**Q: Since pptx-author just generates a file, I assume it has its own slide style, separate from the decks built live in PowerPoint. True?**

No. The deck conventions of pptx-author, the headless deck-building skill in Anthropic's financial-services repository, are written to mirror the `pitch-deck` skill, which is the live-Office one. Among the conventions it lists is "One idea per slide." The skill also assigns a job to each part of the slide: the title states the takeaway, and the body supports it. So although pptx-author writes a .pptx file to disk instead of editing an open document, Claude is told to follow conventions that match those of the live-Office skill.